Suppose a team runs ongoing agent sessions in a Claude Platform workspace and wants to keep messaging them and starting more. Both activities end if that workspace is switched to Enterprise Frontier Safeguards (EFS). The sessions already open take no further messages, and requests for new Claude Managed Agents sessions are refused. The refusal is part of a wider limit, since turning on EFS makes the workspace decline certain features.